**Group configurations and API request routing**

A group configuration in Claude Code server-managed settings can be used to set where API requests go for that group's members. The effect is confined to Claude Code. Other tools that call the API aren't affected by it. Group configurations give each group of members its own settings in place of one organization-wide configuration; they require an Enterprise plan and aren't available yet for organizations with HIPAA enabled.